**I'm on a 1M-context model in Claude Code, yet `/context` complains about 200k. Did I lose my big window? Requests still seem to go through.**

You have probably crossed a compaction window, which is a different limit from the model's context window. The 200K boundary on 1M-context models is one example. When that is the limit you passed, `/context` words its warning like this:

```text
Context is 94k tokens past the 200k-token compaction window — run /compact to reduce usage.
```

A compaction window can be set lower than the model's context window, which is why requests beyond it can still succeed. The warning for outgrowing the context window itself starts with `Context exceeds` instead.